Someone maintaining a grant-search assistant wants to line up its logs against Anthropic's published numbers on reused input, and hunts for a field that ties requests into one conversation. The Claude API has no conversation identifier. For its August 2026 prompt cache-read statistics, Anthropic used a stand-in for conversation length instead. An organization-day, meaning one organization's usage on one day, counted as an agent loop when four conditions held: its requests carried tool definitions and tool results, its prompts held 9 or more prior tool calls on average, caching was used, and it made at least 10 such requests. The developer can apply the same four tests to each day of logs. If the assistant averages only three tool calls per prompt, its days fall outside the definition, and the published agent-loop shares describe a different kind of traffic.